The Claude Platform page in the Google Cloud console, at https://console.cloud.google.com/agent-platform/claude-platform, is the entry point to the Claude Console for Claude Models on Google Cloud (Anthropic managed). Select your project, select **Anthropic managed**, and click **Open Claude Console**. Do this ahead of following any Claude Console link, for example during setup of Enterprise Frontier Safeguards (beta), because a link opens in the Anthropic organization that your browser is signed in to.